**I came across "Mailtrap" while browsing plugins in the Claude marketplace. What's it for?**

Mailtrap is a plugin listed in the Claude marketplace on claude.com, and its stated purpose is to "Send emails and manage templates using Mailtrap." The name refers to Mailtrap.io, the email platform that the plugin connects to. In practice, adding it gives an AI assistant two headline jobs it can do through Mailtrap: sending email and looking after email templates. The plugin is an MCP (Model Context Protocol) server, and the listing has an "Add to Claude" button that opens in a new tab.